**Why a Claude tool loop may send `thread` without being asked**

An agent's tool loop can start sending only new messages per request even though its code never set the `thread` field. It can also drop that field after a `thread_unsupported_request` error, re-sending the refused turn and all following turns unthreaded. This is the default behavior of the SDK's beta tool runner, which runs on a message thread (a beta Messages API feature) configured with `continue_unthreaded`. The default applies on platforms that support threads and in SDK releases containing the thread helper, such as TypeScript `@anthropic-ai/sdk` 1.2.0 or later.